Claude Sonnet 5.5 lost about 15 points when its effort was lowered one level on Anthropic's internal agentic-coding benchmark. At `high`, its default, it scored 77.8% for $0.33 USD per attempt. At `medium` it scored 62.7% for $0.16 USD, about 48% of the `high` cost. Anthropic took both measurements on September 24, 2026, with one attempt per task and no advisor model involved.